If a draft from Claude Cowork should resemble work you already like, place that sample in the working folder Claude has access to, and Claude follows your structure and voice. If you'd rather compare approaches, request alternatives and either choose the strongest or combine the best lines from several. The phrase to add to the prompt for those alternatives is "draft three versions with different angles."